**Migration walkthrough: from one long research loop to parallel copies (Python SDK)**

A research agent on Claude Managed Agents (beta) that reads every source in a single thread fills its context with reading. Giving it a `multiagent` block lets it act as a coordinator that hands self-contained sub-tasks to copies of itself and combines their reports. The first version needs only one entry, `{"type": "self"}`, in the roster (the list of agents it may delegate to).

```python
agent = client.beta.agents.create(
    name="Research assistant",
    description="Researches a question end to end. A copy can be spawned to own one well-scoped sub-question.",
    model="claude-opus-5-6",
    system="You are a research assistant. When a request splits into independent sub-questions, delegate each to a copy of yourself, one self-contained task per copy, then verify and combine their reports. When a request needs dozens of sources read, start a workflow run that reads them in parallel and combines the findings.",
    tools=[{"type": "agent_toolset_20260401",
            "default_config": {"permission_policy": {"type": "auto"}},
            "configs": [{"name": n, "enabled": True} for n in ("web_fetch", "web_search")]}],
    multiagent={"type": "multiagent_20261001",
                "subagents": {"type": "enabled", "predefined_agents": [{"type": "self"}]},
                "workflows": {"type": "enabled"}},
)

session = client.beta.sessions.create(
    agent=agent.id, environment_id=env.id, async_tools={"type": "enabled"},
    budget={"type": "limit", "max_list_cost": {"amount": "2500", "currency": "USD"}},
)
```

Read the agent call first. Its `description` states what a spawned copy is for. The `multiagent` block has the type `multiagent_20261001`; `subagents` holds the roster, and `workflows` enables workflow runs, which handle work with many pieces. Since research depends on the web, `configs` enables `web_fetch` and `web_search` by name, while `default_config` sets the toolset's default permission policy to `auto`.

The session call carries no `multiagent` block, because that belongs to the agent definition. It passes the agent's ID, the ID of an existing environment (`env`), `async_tools` and a `budget`. The amount is a string in cents, so `"2500"` caps the session at $25.00, and workflow runs are included in that cap.

The SDK adds the `managed-agents-2026-04-01` beta header itself, and the client still creates one session and reads one stream.